Summarizing a text file that a Model Context Protocol (MCP) server exposes means getting the file and the instruction into the same user message. A connected MCP client reads the resource by its URI. The Anthropic TypeScript SDK's beta helper `mcpResourceToContent` then converts it for the `content` array of an `anthropic.beta.messages.create()` request. Expect `UnsupportedMCPValueError` if the resource has a MIME type or another value unsupported by the Claude API.

```typescript
import { mcpResourceToContent } from "@anthropic-ai/sdk/helpers/beta/mcp";

const resource = await mcpClient.readResource({ uri: "file:///path/to/doc.txt" });
await anthropic.beta.messages.create({
  model: "claude-opus-5-6",
  max_tokens: 1024,
  messages: [{
    role: "user",
    content: [mcpResourceToContent(resource), { type: "text", text: "Summarize this document" }]
  }]
});
```